# Design Note: A Nightly TODO Summarizer on the TypeScript Claude Agent SDK

**Purpose.** A batch job summarizes open TODOs in several repositories, making one single-shot `query()` call for each.

**Each repository is its session's `cwd`.** Claude Code derives several things from the working directory: which project's settings and hooks load, where session skills are discovered, and which project a stored session belongs to. Setting `cwd` to the repository root ties all three to the right project.

**A shared notes folder goes in `additionalDirectories`.** The folder sits outside every repository, and this option (`add_dirs` in Python) lets tools reach it. The grant covers file access and not configuration, which is why the repositories themselves are not attached this way.

**API traffic uses the team gateway.** The job sets `ANTHROPIC_BASE_URL` through the `env` option. TypeScript's `env` replaces the subprocess environment, so `process.env` is spread in to retain `PATH`, `HOME` and `ANTHROPIC_API_KEY`. If responses turn out slow or stalled, the same option can carry the variables that tune Claude Code's API timeouts and stall detection.

**One capped repository must not end the batch.** When a single-shot run reaches its turn or spend cap, the SDK yields the cap result and raises afterward. Each loop therefore has its own try block.

```typescript
for (const repo of repos) {
  try {
    for await (const message of query({
      prompt: "Summarize the open TODOs in this repo",
      options: {
        cwd: repo,
        maxTurns: 8,
        env: { ...process.env, ANTHROPIC_BASE_URL: "https://gateway.example.com" },
      },
    })) {
      if (message.type === "result") console.log(repo, message.subtype);
    }
  } catch (error) {
    console.error(repo, error);
  }
}
```